`review-issue`, the command in Anthropic's claude-cookbooks repository that drafts responses to GitHub issues, limits how much explanation goes into a reply. Its Response Tone Guidelines tell Claude to "link to resources rather than explaining everything inline." They also include the instruction "Don't over-explain or be overly apologetic," which rules out both excess detail and excess apology in an issue reply.